`storage_attach_limit_reached` is an HTTP 400 error in the Claude API's beta External Storage feature, which covers buckets registered from an organization's own cloud account. It means the Workspace has reached its limit of 100 different External Storage resources attached over its lifetime. Detached storage still counts toward that limit until it is deleted. `BetaStorageAttachLimitReachedErrorDetails` contains only the code:

```json
{"error_code": "storage_attach_limit_reached"}
```